`generatePKCE()` is the Kotlin function for Android in the PKCE guide of the Zoom plugin, a partner-built plugin in Anthropic's knowledge-work-plugins repository. It returns a `Pair<String, String>` holding the code verifier and the code challenge used in PKCE (Proof Key for Code Exchange). After creating the random verifier, the function hashes `verifier.toByteArray()` with a digest from `MessageDigest.getInstance("SHA-256")` and Base64-encodes the hash with the same three flags that it used for the verifier.

```kotlin
val digest = MessageDigest.getInstance("SHA-256")
val hash = digest.digest(verifier.toByteArray())
val challenge = Base64.encodeToString(hash,
    Base64.URL_SAFE or Base64.NO_WRAP or Base64.NO_PADDING)

return Pair(verifier, challenge)
```